The Anthropic account representative handles two Access Transparency questions: how to request the feature, and whether an organization has it enabled already. Access Transparency is offered to eligible customers and writes an `anthropic_access` activity to the Compliance API Activity Feed for each human view of covered content by an Anthropic employee. The representative can also address eligibility, which an organization may check in its contract terms as well.